**Logs and events in Claude's Datadog connector: which tools?**

There are two tools for each. For logs, the Datadog connector for Claude provides `search_datadog_logs` and `analyze_datadog_logs`. For events, it provides `search_datadog_events` and `aggregate_events`. Both pairs begin with a search tool, but the second tool differs: logs get an analyze tool and events get an aggregate tool. Note too that `aggregate_events` has no "datadog" in its name, unlike the other three. RUM events are handled by a separate pair in the same connector, `search_datadog_rum_events` and `aggregate_rum_events`.